An auto-repair chain gives its diagnostics agent a shared parts handbook to consult and a notebook to fill in. The developer searches the session's event stream for a special "remembered something" event, finds none, and wonders whether memory is working.

It probably is. In a self-hosted Claude Managed Agents session, the agent handles memory stores with the ordinary `read`, `write`, `edit`, `glob` and `grep` file tools, and those reads and writes appear in the event stream as ordinary tool events. Look for file operations on paths under `/mnt/memory/`.

The SDK worker, `EnvironmentWorker` (Python, TypeScript or Go), makes this possible by adding each store directory to the file tools' `allowed_roots`. A store attached with `access: "read_only"`, which suits the handbook, also goes into `read_only_roots`. Memory stores on self-hosted environments are not available on Claude Platform on AWS or Claude Models on Google Cloud (Anthropic managed).